Kenji manages software spending for a logistics firm in Nagoya and is drafting a budget that includes the company's Claude subscription. He hopes that a different plan might avoid the new charge he has heard about.

Changing plans does not avoid it. Starting April 1, 2026, Anthropic adds Japan's 10% consumption tax (JCT) to all plan prices for Japanese customers, and the tax applies to every invoice from that date onwards. Kenji should therefore budget the plan price plus 10% for each invoice from April 1, 2026, whichever plan the firm uses. A line in his spreadsheet that shows a plan price of 100 units becomes 110 units once the consumption tax is included.